**An unfamiliar name shows up although nobody edited the Bundle**

A job that compares a Claude Tag Bundle's repository lists with yesterday's snapshot can find a difference even when no one touched the Bundle. A rename on GitHub is enough to cause it, whether of a single repository or of a whole GitHub organization. Reads in the Claude Tag API, a beta for Claude Enterprise organizations only, show whatever GitHub calls each repository or organization when the request is made. Expect this from Get Bundle Repositories, the request that returns a Bundle's write access and read-only lists.